**Recording context while it is remembered**

Capturing the context behind a deviation from the team's playbook while the attorney still remembers the deal is the purpose of a weekly check in Anthropic's claude-for-legal Commercial Counsel plugin. Each Monday by default, it looks through recently signed agreements, finds where they depart from the playbook and asks the attorney to log the background. The scheduled agent that does this is called deal-debrief.